An escape-room franchise's developer keeps hunting through logs for an initialization run that never shows up, and is close to requesting a new credential to force it. The booking tools use an MCP tunnel in Claude Enterprise, installed with `kubectl apply`.

The missing run is expected. Setup doesn't run when the install's certificate option is your own server certificate, and `kubectl apply` installs require exactly that option. The "run setup" step of a repair therefore doesn't happen on this install.

For other repairs, a `kubectl apply` install (Kustomize included) follows the Helm instructions wherever it has none of its own. If the tunnel's page in claude.ai shows a **Beta** badge or **Beta token**, or lacks **Connect tokens**, it's a research preview tunnel, and these instructions need release 3.0.0 or later.